A draft pull request from a listed bot, meaning one named in `.claude/skills/steward/SKILL.md`, can sit with failing checks while Claude's PR Steward stays idle. Marking it ready for review is the first move, and when the checks failed earlier, an `@claude steward` comment is needed as well. To have PR Steward begin on drafts without those steps, change the repository's **Steward** option on the **Claude Ship** page to **On (including drafts)**.